Showing a label for each role-based access control (RBAC) role, or finding out which roles an RBAC group has, takes different field names in Anthropic's Admin API from version `2026-10-21` onward. That version stopped returning `name` for roles and `roles` for groups. With `anthropic-version: 2026-10-21` set, the role's label comes from `display_name`, and the group's roles come from `role_ids`.